**Q: If a retry with a fallback credit token goes wrong, do I pay? And can I claim the discount afterward if it went through at full price?**

Those two outcomes are handled differently under fallback credit, the Claude Platform beta (`fallback-credit-2026-07-01`) that discounts cached tokens when you retry a refused request on another model. A retry that the API rejects isn't billed. A retry that was served at the normal price stays at that price and is never credited later. The second case can arise with best-effort retries, which succeed at the normal price when the credit token fails. Log `usage.fallback_credit.status.reason` to learn the cause when that happens.